`InMeetingServiceListener` is the listener through which a Zoom Meeting SDK app on Android receives AI Companion events. In the example from the partner-built Zoom plugin for Claude, it is passed to `inMeetingService.addListener(...)` and overrides two methods. `onAICompanionActiveChanged(boolean isActive)` reports a change in active state, and `onAICompanionFeaturesChanged()` is where the app re-checks features by calling `getAvailableFeatures()` on its AI Companion controller, `aiController`.

```java
inMeetingService.addListener(new InMeetingServiceListener() {
    @Override
    public void onAICompanionActiveChanged(boolean isActive) {
        Log.d("AICompanion", "Active state changed: " + isActive);
    }
    
    @Override
    public void onAICompanionFeaturesChanged() {
        // Re-check available features
        List<AICompanionFeature> features = aiController.getAvailableFeatures();
    }
});
```